When a caller's order status changes, a food-delivery voice agent appends a note for Claude as a message with `role: "system"`. Its router sometimes picks Claude Opus 4.7, and those calls fail with a 400 error. A teammate proposes deleting the notes from the database.

The notes should stay stored. Only select Claude models accept `role: "system"` messages, and Claude Opus 4.7 rejects them. The fix belongs in the code that picks the model, here the router, which should build each request for its target. For a model that doesn't accept such messages, the router leaves them out of that one request and moves any instructions or tool changes the model needs into that request's top-level system prompt and tools.

An untouched stored history lets later requests to a model with preserved thinking pass the prefix check, which fails when content before a thinking block has changed.